**Background-task model in the Amazon Bedrock or Agent Platform format**

In the Amazon Bedrock or Google Cloud's Agent Platform format, Claude Code connected to an LLM gateway runs background tasks, such as generating session titles, on the default Sonnet model. Once a main model is selected, those tasks use the main model. Both rules hold only while `ANTHROPIC_DEFAULT_HAIKU_MODEL` isn't pinning a model, since a pinned model takes over the background work.